Turning a tag-change event into a readable key name such as `cost_code` takes a second lookup. When tags change on a Claude Enterprise chat, the Compliance API's Activity Feed records `claude_chat_tags_updated` with the IDs of the affected tag keys, each starting with `tkey_`, and with neither key text nor values. To learn what an ID stands for, fetch that tag key by ID. The credential for this lookup is an Enterprise Admin API key with the `read:project_tags` scope.